Shoppers in an outdoor gear advice chat can scroll back through everything, including old product lookups. The developer wants Claude to see a slimmer version and has sketched a design with two message lists, one for display and one for the model, plus code to reconcile them.

Context editing on the Claude API removes the need for the second list. The feature is in beta and is available on all supported Claude models. The API applies the edits before the prompt reaches Claude, so the application keeps its full, unmodified history and never has to sync it with the edited version. In Python, the complete list is sent each time:

```python
response = client.beta.messages.create(
    model="claude-opus-5-6",
    max_tokens=4096,
    messages=full_history,
    tools=[{"type": "web_search_20250305", "name": "web_search"}],
    betas=["context-management-2025-06-27"],
    context_management={"edits": [{"type": "clear_tool_uses_20250919"}]},
)
```

The `clear_tool_uses_20250919` strategy clears the oldest tool results server-side, while `full_history` still powers the scrollback view unchanged.